**Can I wait for an email if I use Claude through a cloud platform?**

*We're on Claude Platform on AWS, which Anthropic runs itself. So I'll get a retirement email and don't need to monitor anything, right?*

Don't plan around that email. Anthropic's retirement emails go to customers with active deployments of the model on the Claude API. If you use a cloud platform, even one that Anthropic operates, you should look up which retirement dates apply to you.

Claude Platform on AWS, Claude Models on Google Cloud (Anthropic managed), and Microsoft Foundry follow the dates on Anthropic's model deprecations page, which names a platform when its date differs. Amazon Bedrock and Claude Models on Google Cloud (Google managed) are partner-operated and set their own schedules, so customers there check those platforms' model tables.